For Claude to read workflow runs, job logs and test results from GitHub Actions, the `actions: read` permission has to be configured. The access described applies to the pull request on which Claude has been tagged. Viewing CI results in this way is one of the listed capabilities of Claude Code Action, Anthropic's Claude Code action for GitHub PRs and issues.